Hannah is writing an MCP server for her company's mail system. Her draft sends the entire message, body and all, every time something lands in a mailbox, although most messages need no reaction.

The guidance for MCP Events (`io.modelcontextprotocol/events`, the Beta extension of the Model Context Protocol that delivers upstream events to clients) points the other way. Servers should send minimal payloads. The payload, meaning the data that travels with each event, needs only enough to identify the event and triage it.

For Hannah's new-mail event, that means fields such as the sender, the subject and an ID. She describes those fields in the event type's `payloadSchema`. When the agent decides that a message deserves attention, the client fetches the full content with tools, and those calls go through normal MCP authorization.